A staff engineer at a retailer notices two things: trivial edits and checkout changes get the same scrutiny, and the same date-handling flag has landed on her desk all week.

Two promotion policy rules in Anthropic's article "How to prepare for AI-driven code modernization projects" apply. The promotion policy is the agreed, tiered path that sets how deeply humans review each change. One rule is to tier changes by blast radius and agent confidence, using the organization's own change or risk classification if it has one, and keeping full human review for critical paths.

The other is "Fix recurring flags at the source." She should group and analyze flagged changes over time. When the same kind of flag keeps recurring, she fixes the cause in the agentic workflow or in the certificate (the conditions each change must meet) rather than reviewing each instance.